**`manifest_version` examples: input and output**

`manifest_version` in the Claude Enterprise Plugins API is the plugin's declared `version` with one leading `v` or `V` removed: `"v1.4.0"` reads `"1.4.0"`. It is `null` when the remainder does not start with a digit, as with `"latest"`, when it exceeds 64 characters, when it contains anything besides ASCII letters, digits, `.`, `+`, and `-`, or when no version was declared or recorded. The declared `version` never causes an upload to be refused, and `manifest_version` is not unique.